**Reply to a developer: "Nothing in my code changed, yet Claude Opus 5.6 rejects the conversation"**

Thanks for the details. You use the MCP connector with the Messages API, the MCP server's maintainers updated its tools yesterday, and ongoing conversations now return a "bound to a different conversation" 400 error.

The likely cause is the prefix check. Whenever you resend a thinking block, Claude Opus 5.6 requires the `system` prompt, the `tools`, and the preceding messages to be as they were. With the MCP connector and no pinned tool list, a change to a server's tools can fail that check without any change on your side. Pinning MCP tool lists, a beta feature, addresses this. For tool changes you make deliberately, another beta lets you add or remove tools in a system message; it needs the beta header for your platform and keeps prompt cache hits.

To rescue conversations that are already stuck, you can have the API drop the failing blocks. Send this header:

```text
anthropic-beta: thinking-binding-controls-2026-08-01
```

and extend `thinking`, keeping any `display` setting beside the new field:

```json
{
  "thinking": {
    "type": "adaptive",
    "block_binding": { "prefix_mismatch_behavior": "drop_block" }
  }
}
```

Apply both to each remaining request in the conversation; doing it once isn't enough. Use this only as a stopgap: the dropped reasoning is gone from the request, and output tokens can rise.

You mentioned that your prefix check test passed. If it ran on Claude Opus 5.5, that run covered neither MCP tool lists nor progress updates (the `thinking` blocks holding text between tool calls). Repeat it on Claude Opus 5.6 to catch edits that review missed.